A mobile developer already has a client that chats with an agent running in Docker. The backend team is moving it to a cluster, and he asks what his requests must change.

For the Kubernetes tier of the Claude Agent SDK hosting cookbook (anthropics/claude-cookbooks), the path and shape match Tiers 1 and 2. The base URL changes, and the gateway now requires a bearer token identifying the calling tenant:

```bash
curl -N -X POST http://localhost:8080/sessions/demo/messages \
  -H "Authorization: Bearer $ALICE_TOKEN" \
  -H 'Content-Type: application/json' \
  -d '{"prompt": "What tools do you have?"}'
```

The first request on a new `session_id` (here `demo`) claims a pre-warmed standby pod, or spawns one if the pool is empty. Later requests with the same `session_id` route to that same pod, so the agent sees a continuous conversation.